**I installed a connector from a Community listing in Claude's directory. Surely its MCP App still shows in my sidebar if it's pinned?**

It doesn't. When a user installs a connector from a Community listing, Claude shows that connector's MCP Apps neither on the **Artifacts** page nor in the sidebar, and pinned apps are not an exception.

Opening an app from those places relies on a global entry point, a mark on one of the connector's tools. Only remote connectors that carry the Verified label in the directory, or custom connectors, can have entry points. With a Community-listed connector, you open the app by asking Claude for it in a conversation.